**A conversation about identity and control in Claude Managed Agents**

**Mei:** My calendar agent has to act for each of our users in a third-party scheduling service. Where do their credentials go?

**Olu:** In vaults. A vault in Claude Managed Agents stores per-user credentials for third-party services. You register them one time, and whenever you create a session you reference the vault by ID.

**Mei:** The agent also calls an OAuth-protected MCP server for room bookings, and there it shouldn't be any particular user. It should just be the agent.

**Olu:** Then look at workload authorization grants, which come under vaults. They let an agent call an OAuth-protected MCP server as itself. A grant is signed and short-lived, and you have no secret to store.

**Mei:** Is the MCP server part of the vault too?

**Olu:** MCP servers are one of the five parts of the agent configuration, next to the model, system prompt, tools and skills. That configuration is what a session runs, and it's reusable and versioned. One configuration can back every user's sessions while the vault ID you pass differs.

**Mei:** Suppose the agent has valid credentials and decides to cancel someone's meeting. I'd want a person to confirm that.

**Olu:** That is the job of permission policies. They control whether a tool call is allowed, waits for your approval, or is checked by the server.

**Mei:** Only for the built-in tools?

**Olu:** No, they reach built-in, MCP and custom tools. Make the cancel call wait for approval.